# Briefing: The Meeting SDK Linux 5-Minute Preflight Runbook

**What it is.** Anthropic's knowledge-work-plugins repository on GitHub holds a Zoom plugin under `partner-built/zoom-plugin`. It is a Claude plugin for planning, building and debugging Zoom integrations. Among its files is `skills/meeting-sdk/linux/RUNBOOK.md`, titled "Meeting SDK Linux 5-Minute Preflight Runbook". It is meant to be used before deep debugging of a Zoom Meeting SDK integration on Linux.

**Its status.** The runbook describes itself as an operational convention that is recommended. It is not a required skill file, and the skill's entrypoint is `SKILL.md`.

**How it proceeds.** Five confirmations come first, and two diagnostic aids follow them:

1. Integration surface
2. Required credentials
3. Lifecycle order
4. Event/state handling
5. Cleanup and upgrade posture
6. Quick probes
7. Fast decision tree

**The opening check.** The integration surface step establishes what is being built. The developer confirms that the project is a Meeting SDK embed path for Linux and does not rely on a REST `join_url` only. The runbook advises choosing the default/full UI first and moving to a custom UI after join/start is stable. Wrapper platforms, which it lists as Web, React Native and Electron, require extra runtime and bridge checks.

**A standing warning.** SDK and API names can drift by version. The runbook therefore says to validate current names against the docs or raw docs before release. It points to the official documentation at https://developers.zoom.us/docs/meeting-sdk/linux/ and to raw docs in the repository at `raw-docs/developers.zoom.us/docs/meeting-sdk/linux/`.